The default key of a Google Cloud Storage bucket used as customer-owned storage for Enterprise Frontier Safeguards (EFS, beta on Claude Platform) is set by the setup file and shouldn't be changed. Each time the bucket is attached to a workspace, Anthropic checks that the default key is the one the bucket had when you activated it. A different key makes the Admin API attach request fail.